`.addBeta()` enables a particular beta feature in the Anthropic Java SDK by adding that feature's beta header while the message parameters are being built. It works together with the client's `beta()` method, through which most beta API features are reached. Beta features of the Claude API are offered ahead of general release to gather early feedback and test new functionality. This example adds the header for context editing:

```java
client.beta().messages().create(
    MessageCreateParams.builder()
        .model(Model.CLAUDE_OPUS_5_6)
        .maxTokens(1024L)
        .addBeta(AnthropicBeta.CONTEXT_MANAGEMENT_2025_06_27)
        .addUserMessage("Hello, Claude")
        .build());
```